Repeating an issuer's own `issuer_url` as the `iss` entry in `claims` narrows nothing, so the Claude API does not treat that entry as sufficient matching for a federation rule. The rule still has to satisfy the requirement for at least one of `subject_prefix` (not wildcard-only, like `*`), `claims` or `condition` in some other way. This limit belongs to `FederationRuleMatch`, the object that tests incoming JSON Web Tokens.